When a customer uploads a photo album's captions to a scrapbook app, the backend sends all 40 rewrites to the Claude API at the same instant. Some come back as rate limit errors, although the limit the developer planned for is 60 requests per minute.

Claude API rate limits can be hit over a shorter interval than the one stated. A rate of 60 requests per minute (RPM) might be enforced as 1 request per second, so a short burst can exceed the limit even when the minute's total stays low.

The API uses the token bucket algorithm: capacity is continuously replenished up to the maximum limit, and it is not reset at fixed intervals. Waiting for the top of the next minute therefore targets a reset that does not exist. The backend should spread the 40 calls out over time.